The Attentive MCP server, which links an Attentive account to Claude and other AI assistants, includes segment features for working with audiences. Users can create and update audience segments built from the subscriber and product attributes in their account. They can also check the size of a segment before sending. The Claude marketplace listing presents this under the key feature heading Segments.